Performance monitoring for Cowork uses the events exported through OpenTelemetry and focuses on two timings: how long API requests take and how long tools take to execute. Tracking both helps identify performance bottlenecks. On the `api_request` event, the request duration appears in milliseconds as `duration_ms`. The export is available on Team and Enterprise plans, and sessions that run on a user's computer need Claude desktop app version 1.1.4173 or later.